**Which costs more when self-hosting agents: the container or the tokens?**

About five cents an hour ($0.05) is the rough price of keeping a minimally provisioned container running. A single long agent session, by contrast, can spend dollars. That larger sum goes to Anthropic tokens, and in a Claude Agent SDK deployment on your own infrastructure, tokens typically outweigh the container bill by ten times or more. The comparison describes the typical case, and the hourly container figure is approximate.